`POST /v1/messages/batches` is the Claude API endpoint of the Message Batches API. It accepts a group of Messages API requests, called a batch, and processes them asynchronously: the caller submits the batch and collects the results after processing has ended. Requests sent this way are billed at 50% of standard prices. The reduction covers all token usage in the batch, so every token a batched request consumes costs half of its standard price.